An organization can hand every user of Claude Desktop on 3P a prepared project whose instructions Claude receives in each task inside it. Each person works in a personal copy and is free to modify, archive, or delete it. Two limits follow: an administrator's update skips any copy that its user has changed, and withdrawing the project from the configuration does not take copies away. The key for this is `managedProjects` ("Managed projects", an array of objects, since 20.10192.0).